**Why the Vercel sandbox demo logs `REFUSED`**

A `REFUSED` entry in the function log of the claude-quickstarts Vercel self-hosted sandbox demo means that a work item arrived without a per-session secret and was force-stopped. This happens because certain environments issue no such secrets. There is an override that runs the item with the environment key placed inside the Sandbox, and it should be used only if all sessions in the environment trust one another. The override is `ALLOW_ENVIRONMENT_KEY_IN_SANDBOX=true`, set through `vercel env add`.